A brewery supply shop is adding a Claude-powered helper that suggests hop substitutions, and its lone developer has stalled on one question: how many sample requests does it take to tell whether the thing works? She has seen suggestions ranging from five to a thousand.

What she is building is an eval: a set of input examples, a way to run the app on each one, and a way to grade each output. For a first eval of a Claude application, the target is somewhere between fifteen and a hundred inputs. Under fifteen, one flaky case swings the score. Well past a hundred, the shop owner won't review them all before approving the set.

She can start with forty requests and add more later. The exception is an eval meant for repeated rounds of improvement, which should also be sized against the change she hopes to detect.